Amazon Bedrock (bedrock-runtime) and Amazon Bedrock keep separate Messages API lists for effort, the parameter that scales the tokens Claude spends on a reply. Seven models are on the bedrock-runtime list and missing from the Amazon Bedrock one: Claude Fable 5.2, Claude Mythos 5.2, Claude Opus 5.6, Claude Opus 4.6, Claude Opus 4.5, Claude Sonnet 5.6 and Claude Sonnet 4.6.